**Locating `enable_api_keys` in compliance activity data**

The boolean `enable_api_keys` is optional and defaults to `true`. In the Compliance API it is nested inside a value object instead of standing as an update type of its own, so it is read from `current_value` or `previous_value`, either of which may be null. The update that holds it describes a change to the organization's default workspace setting and is typed `default_workspace_settings`. Query `GET /v1/compliance/activities` and check the `updates` of `ClaudeOrganizationSettingsUpdated` activities to find it.